Choir members rehearsing online keep asking for a single button that silences their microphone and brings it back. The volunteer who looks after the choir's Vue 3 app wonders whether she has to track the state herself.

In the Vue 3 example from the Zoom plugin for Claude (anthropics/knowledge-work-plugins), the Zoom Video SDK's media stream reports the state. The function checks `isAudioMuted()`. If the user is muted, it calls `unmuteAudio()`; if not, it calls `muteAudio()`. The `stream` ref holds the result of `getMediaStream()` after joining, and the function returns early while that ref is empty.

```typescript
const toggleMute = async () => {
  if (!stream.value) return;
  const muted = stream.value.isAudioMuted();
  if (muted) {
    await stream.value.unmuteAudio();
  } else {
    await stream.value.muteAudio();
  }
};
```

The template binds it with `<button @click="toggleMute">Toggle Mute</button>`.